**I assumed a reference file in an Agent Skill just restates `SKILL.md` at greater length. Can it introduce libraries the main instructions never cover?**

It can. A bundled reference file is a place for material that the main instructions leave out, and Claude loads it only when needed. In Anthropic's PDF Skill example, `pdf/reference.md` holds advanced PDF processing features, detailed examples and additional libraries. One of those is `pypdfium2`, a Python binding for PDFium, which is Chromium's PDF library, described there as excellent for fast PDF rendering and image generation. The quick start in `pdf/SKILL.md` uses `pypdf` instead. The link between the two files is a sentence in the overview of `SKILL.md` that sends Claude to `./reference.md` for advanced needs.